From the web or the Claude mobile app, you can change how freely Claude acts in a Claude Code session running on your own machine, but one mode is out of reach: Bypass permissions can't be chosen there. This is how Remote Control behaves for a session you launched yourself. The choices are Manual, Accept edits, Plan, and Auto, and the last one depends on the session satisfying the availability requirements for auto mode.